If you have a working tool function for the Claude API and would rather not hand-write its JSON schema, there is an easier route. Gather two inputs: the function's code and Anthropic's documentation on tool use, which supplies the best practices as context. Hand both to Claude with a request for a JSON schema for tool calling. Claude returns a properly formatted schema, and you paste that result into your code file.